**The case where waiting costs time**

Leaving Claude's wait call unanswered until a result is ready is the normal practice with async tools on the Claude Messages API. It backfires when the same response also has a server tool or MCP connector call without a result, because the API runs that call only on your next request. Reply promptly in one `user` message, which may hold running first results and late results of earlier calls as well as the wait answer. This applies when `stop_reason` is `tool_use`.